**Q: Which ext-apps version does the build-mcp-app skill load?**

Version 1.2.2. Anthropic's mcp-server-dev plugin pins the package as `@modelcontextprotocol/ext-apps@1.2.2` and records it as a CDN pin. `build-mcp-app` is the plugin's skill for adding interactive UI widgets, such as forms, pickers and confirm dialogs, that render inline in chat.

The pin is stated in two files of that skill: `build-mcp-app/SKILL.md` and `build-mcp-app/references/widget-templates.md`. The plugin tracks it in `versions.md`, a file under the `build-mcp-server` skill that lists version-sensitive claims. There the pin is marked as last verified in 2026-03, so 1.2.2 reflects what was checked at that date.